**Letting each user decide whether Claude reads other sessions**

For a per-user choice in Claude Desktop on third-party (3P), the administrator lists none of `mcp__session_info__list_sessions`, `mcp__session_info__read_transcript`, or `mcp__session_info__conversation_search` in `disabledBuiltinTools`. Each person can then end both the search and the list of tasks for their own chats and tasks. Two things stay reachable: from 20.12914.0, a thread's project chat and that chat's other threads, read from the thread, and from 20.3155.0, other sessions' live artifacts, designs, and slide decks, opened and changed in a chat. On 19.56994.0 or later, the user goes to **Settings > Your Claude** and turns off **Search and reference chats**.